Amara's billing agent has three functions that her application runs: checking a balance, issuing a refund and adjusting a due date. She has been planning a home-made approval queue so that refunds wait for a yes while balance checks go straight through.

Claude Managed Agents on Amazon Bedrock (beta) handles this with the `permission_policy` of each custom tool. A custom tool is one that the API client runs, defined in the `tools` array of `POST /anthropic/v1/agents`. The policy sets how the server decides each call:

- `always_allow` allows the call.
- `always_ask` asks for a `user.tool_confirmation` first.
- `auto` judges each call and can allow it, ask or refuse it.

Amara gives the balance check `always_allow` and the refund `always_ask`. For due dates she picks `auto`, knowing that some calls may be refused. Calls arrive as `agent.custom_tool_use` events, and each one tells her client what to do next.